**What `request_match` in the Rust SDK corresponds to in Claude Tag**

Rust code for the Claude Tag API (beta, Claude Enterprise organizations only) sets `request_match` on a domain entry, the item of a Bundle that allows or blocks hosts. C# and Go code sets `Match` for the same purpose, along with `Action`. A Bundle treats two entries as duplicates when both of these fields agree, even if the lists inside the matching field are ordered differently, and the API answers with `domain_already_exists`. Behind the SDK spellings, `request_match` and `Match` are the API's `match` field, and `Action` is its `action` field.